**Our AWS account has run Claude on Bedrock for a long time, so it should be ready for Claude Platform on AWS with no account-level setup, correct?**

Not correct, and this is a known pitfall when migrating. Claude Platform on AWS needs outbound web identity federation enabled on the AWS account before you send the first request. Amazon Bedrock has no such requirement, so a history of Bedrock traffic doesn't show that the step was done.

You enable it once per AWS account, for each account that hasn't used Claude Platform on AWS before. If you migrate with separate development and production accounts and neither has used the platform, each one needs the step. Skip it and every request from that account fails with a federation error.